**We want to phase out a project tag value in Claude. Who can archive it, and will projects using it go blank?**

An organization owner does it on the tags page in claude.ai, at https://claude.ai/admin-settings/tags. That page is where owners archive or restore a value on a tag key's list, and also where they archive or restore an entire tag key. The project tag endpoints of the Admin API (in beta) don't include those actions.

Nothing goes blank. Archiving changes no project: each one keeps the tags that it has, and the Admin API continues to return them. What changes is future use, since an archived value can't be set on a project that doesn't already have it.